**An agent that works in parallel with its own tool calls**

For a Claude Managed Agents session in which the agent should make progress and answer you during long-running tool calls, opt in at the moment the session is created. One caution comes with the choice: the way your client responds to tool calls is different once it is on. The capability is the async tools beta of December 9, 2026, activated by giving `async_tools` the value `{"type": "enabled"}`.